**Conditions behind the Claude button's default sizes**

The default sizes of the Claude button in Claude Platform OAuth (beta) assume two things: the button's font size is the default 14 pixels, and the page's root font size is 16 pixels. Under those conditions the button is 40 pixels high with an 8-pixel corner radius. Padding is 8 pixels above and below and 12 pixels at the sides. The logo measures 20 by 20 pixels and stands 10 pixels from the words.